Org reports in Claude Academy covers an organization's current members, for the courses that count toward that organization. A course counts toward the organization the learner was signed in with when it was first added to their Academy history. That first addition happens either by enrolling on Academy or by importing history from Skilljar (Anthropic's old course site, anthropic.skilljar.com), whichever came first. The attribution holds unless the learner later moves the course.